Someone looking for a general-purpose Messages API client will not find one in Anthropic's Swift package for Apple's Foundation Models framework; direct access to the Messages API from another language is the job of the Client SDKs. What the package exposes is a Foundation Models provider conformance, along with types for configuring it and reporting on it, among them `AuthMode`, `ClaudeModel`, `ClaudeServerTool`, `ClaudeServerToolActivity`, and `ClaudeLanguageModel`. The package, in beta, is Claude for Foundation Models.